The pause procedure for a flagged Claude Managed Agents agent has three steps:

1. Click **Pause agent** on the page with the agent's risk detection findings, and confirm.
2. Apply the fix, and update the existing sessions.
3. Click **Resume**, then confirm with **Resume agent**.

Before step 1, note that pausing ends the sandboxes of all the agent's sessions, and step 3 doesn't restore them.